**I'm reading the original MCP tasks design and I'm puzzled. With no handshake, how was a client supposed to know whether to wait for the answer or start polling?**

It didn't need to know in advance. In SEP-1686, the Model Context Protocol (MCP) tasks proposal created 2025-10-20, the client runs a race between two paths. One path waits for the original request's response. The other waits for the `notifications/tasks/created` notification and then polls for the task's result. Whichever path completes first supplies the result that the client uses. This race is how the design degrades gracefully with neither capability negotiation nor version detection. SEP-1686 is a historical record of the experimental `2025-11-25` feature; the current specification holds the authoritative requirements.